Messages API threshold compaction, a beta that summarizes older context at a token trigger, lists nine models in common across the Claude API, Amazon Bedrock, Amazon Bedrock (bedrock-runtime), Claude Platform on AWS, and Claude Models on Google Cloud (Anthropic managed):

- Claude Opus 5.5, Claude Opus 5, Claude Opus 4.8 and Claude Opus 4.7
- Claude Sonnet 5.5 and Claude Sonnet 5
- Claude Haiku 5.5
- Claude Fable 5.1 and Claude Fable 5